**Is there a programmatic way to inventory and clean up our artifacts?**

*I run tooling for an Enterprise organization. I'd like a script that enumerates the pages people have published from Claude Code, saves a copy of some, and removes the stale ones.*

The Compliance API has artifact endpoints for this on Enterprise plans. They support three operations on artifacts, the interactive pages Claude Code publishes to claude.ai: listing your organization's artifacts, downloading the content of an artifact version, and deleting an artifact. Your script can list first, download the versions you want to keep, and then delete. To see who published, shared, or deleted an artifact, use the Compliance API's Activity Feed instead, which is also for Enterprise plans.